Giving Claude tasks in voice mode means asking it aloud to make or update things like documents, presentations and spreadsheets while you keep talking. The capability is available on Pro, Max, Ultra and Team plans, and it works on Claude Mobile, Claude Desktop, the web and CarPlay. Free and Enterprise plans don't have it, and neither does Claude for Apple Watch.